**Restrictions on `organization_id` for other keys**

The `organization_id` query parameter of List Plugin Versions, in Anthropic's Plugins API for Claude Enterprise organizations, reaches a child organization only with a `read:org_audit` or `read:compliance_org_data` key created for all of a parent organization's linked organizations. Any other key may pass only its own organization's ID, and another organization returns a 404. A key with no organization of its own must always pass `organization_id`.